The launch email went out, people installed Claude Code, and now an IT administrator at a game studio sees the team channel going quiet. He has started drafting weekly feature posts from scratch. Part 2 of Anthropic's Claude Code communications kit saves that work. It is a tips and tricks campaign of twenty ready-to-paste Slack or Teams messages, designed to drive feature activation after launch.

All twenty follow one pattern: a hook, the payoff, a "try it now" prompt, and a docs link. The message on file references, for example, opens with the chore of copying 200 lines into a prompt, explains that typing `@` and a path pulls the file in, and tells readers to type `@` then Tab. He copies each message body into Slack or Teams, treats it as draft copy, and replaces any [bracketed placeholders].